When a user working in Claude needs guidance on a Bitsight product, they can look it up while staying in the same conversation. The guidance comes from a search of the Bitsight Knowledge Base. That search is a capability of the Bitsight MCP server, which connects Claude to Bitsight and is listed in the Claude marketplace under the name Bitsight.